**Onboarding questions from new Claude Code users in a managed organization**

**Do I have to set up GitHub Actions to get the GitHub App?**
No, provided you run 2.1.187 (June 23, 2026) or later. That release made the GitHub Actions workflow setup optional in `/install-github-app`, so you can install only the GitHub App and skip the workflow and secret steps.

**Why does Claude Code say a model is "restricted by your organization's settings"?**
Your organization configured a model restriction, a feature added in 2.1.187. Trying a different route to the same model does not help, because the restrictions were added to the model picker, `--model`, `/model` and `ANTHROPIC_MODEL` alike.

**We use Claude Platform on AWS. Where do I refresh credentials?**
Run `/login` and pick "Claude Platform on AWS - refresh credentials". Version 2.1.186 (June 22, 2026) added the option, and it appears when `awsAuthRefresh` is configured. If the entry is missing, check that configuration first.

**A notice at startup mentions MCP authentication. What should I do?**
Open `/mcp`, which is where the notice points. Version 2.1.193 (June 25, 2026) added it for MCP (Model Context Protocol) servers that need authentication. The same release improved `headersHelper` auth: a 401 or 403 from a tool call causes the helper to re-run and reconnect automatically.

**A plugin name in my settings changed and I did not edit it. Why?**
One explanation is a marketplace rename. From 2.1.193, Claude Code follows marketplace `renames` maps automatically and updates your settings to the new name.